**Textbook passage: the boundaries of a client-run shell**

A client tool is one whose work is carried out by the developer's application and not by Claude. The bash tool on the Claude Messages API (version `bash_20250124`) is of this kind. Claude emits a `tool_use` block that holds a command, the application executes it in a bash process that it owns, and the output travels back in a `tool_result` block.

The first boundary concerns time. Output is not streamed: while a long build runs, none of its lines reach Claude. They arrive when the application sends its next request with the `tool_result` inside.

The second concerns interaction. The session cannot host a program that waits for input on stdin, which excludes `vim`, `less` and password prompts. A command of that kind never completes and blocks the session, so applications give every command a deadline. Graphical programs are excluded as well, since the session is command-line only.

The third concerns place. Anthropic also provides a code execution tool, which runs in Anthropic's sandboxed container. A request that includes both tools gives Claude two separate execution environments with no shared state. A file written in the developer's local bash session does not appear in the container, and a file written in the container does not appear locally. Prompts for such an agent should help Claude tell the two environments apart.

The last concerns data handling. The bash tool is listed as a client-side tool that runs in the developer's environment. On `/v1/messages` it qualifies for zero data retention, subject to the restrictions on Covered Models, and it is eligible for HIPAA readiness too.